**No limit set** appears next to **Monthly spend limit** when an organization on Claude Models on Google Cloud (Anthropic managed) has chosen no value and its usage tier carries no cap. On a tier that does have a cap, that amount is displayed until the organization picks its own. Setting a lower limit calls for at least one person to receive spend limit emails. All of this happens on one Claude Console page, `platform.claude.com/spending/spend-limits`.